**Three mistaken assumptions about the Security posture endpoint**

Integrations that read `GET /v1/compliance/organizations/{organization_id}/security_posture` in the Claude Compliance API can go wrong on the points below. The endpoint lists an organization's security controls, each with fields such as `status`, `rating`, `current_value`, and `attestation`.

**"A live evaluation shows my edit immediately."** Controls are evaluated per request, but an edit made within the last few minutes might still be absent from the response. A job that changes a setting and verifies it seconds later can see the old value. Leave a gap before the check, or repeat it later before reporting a problem.

**"An accepted risk holds until a person withdraws it."** An accepted risk lets a control be rated `passed`, as with the status `failed_check_accepted_risk`, while that risk is in effect. It applies to a current value, and if Anthropic rewords that value, the accepted risk on it is not in effect. Code should read `status` and `rating` from each new response instead of keeping a fixed list of controls assumed to be covered.

**"Each `compliance_api_accessed` activity stands for a successful read."** The activity marks a request, not a delivered result. For a key for the parent organization, or a key for a single organization on Claude Enterprise, one activity is recorded on success and on failure alike, provided that the request passed the key, scope, and version checks and had no query parameter. A call that ends in a 503 with `error.details.error_code` of `posture_evaluation_failed` and its successful retry therefore record two activities while yielding one set of results. Count successful reads from your own HTTP responses.